A knitting-pattern shop sells custom sweater designs that an agent resizes on Claude Managed Agents. Its developer has three jobs to wire up: a page where the buyer watches the work happen, a nightly report listing what each run did, and a server action when a run changes state.

Each job matches one way of receiving session events. The live page fits SSE (Server-Sent Events) streaming at `GET /v1/sessions/{id}/events/stream`, which delivers events in real time over a long-lived connection. The nightly report fits polling at `GET /v1/sessions/{id}/events`, a paginated list that returns right away. The server action fits webhooks: Anthropic POSTs session state transitions to the shop's own HTTPS endpoint, registered in the Console, with HMAC-signed payloads that hold IDs only. For the first two jobs, the SDK offers `client.beta.sessions.events.stream()` and `client.beta.sessions.events.list()`.